**What `claude plugin validate` does not check**

`claude plugin validate`, the Claude Code command for checking a plugin folder, covers syntax and schema errors only. It doesn't run the checks that belong to Anthropic's directory, such as the README, license, and name checks. A passing result from the command therefore doesn't show that those requirements are met. They are tested when you select **Validate** in the developer portal at claude.ai/directory/manage, which runs every validation check.